**Valid values for `--eval-dir` and `experimental.evals`**

`--eval-dir` and the `experimental.evals` value in `plugin.json` set a custom directory for a Claude Code plugin's eval suite. Each takes a relative path made of plain directory names, such as `qa` or `quality/evals`. Absolute paths and paths containing `..` aren't accepted. The two settings react differently to a bad value: passed to the flag, it is an error, whereas an unusable manifest value makes `claude plugin eval` print a `Warning:` line and use `evals/` instead.